**Where do I control individual Gmail actions in Claude? I'd like to switch some off completely.**

Use the connector's **Tool permissions**. Go to your connectors at claude.ai/customize/connectors/yours, select **Gmail**, and find that setting. The options work like this:

* **Needs approval** is where tools that make changes start.
* **Always allow** lets Claude use the tool without asking, until you select **Needs approval** again.
* **Blocked** turns the tool off, which is the one you want.

One caution: in the **Auto** permission mode, Claude can use a **Needs approval** tool without asking unless an automated check flags the action as risky. On Team and Enterprise plans, an Owner or Primary Owner can limit these choices.